`google_cloud_project` is one of three arguments that point the Anthropic Terraform provider (beta) at Claude Models on Google Cloud (Anthropic managed). The other two are `platform`, set to `"google_cloud"`, and `workspace_id`.

```hcl
variable "google_cloud_project" {
  type = string
}

variable "workspace_id" {
  type = string
}

provider "anthropic" {
  platform             = "google_cloud"
  google_cloud_project = var.google_cloud_project
  workspace_id         = var.workspace_id
}
```

On this platform the provider refuses `organization_id` and `profile`, uses Google Cloud's credentials, and has fewer resources available.